Three colleagues at a beekeeping-supply shop each want something different from the agent that answers wholesale order questions. One is building a live screen for staff, one writes a weekly report from finished conversations, and one only wants a server to be told when a run changes state.

Claude Managed Agents has three ways to receive session events, and each colleague needs a different one:

- The live screen uses streaming over Server-Sent Events, at `GET /v1/sessions/{id}/events/stream`, which delivers events in real time.
- The weekly report uses polling, at `GET /v1/sessions/{id}/events`, which returns a paginated list of events right away.
- The state-change alert uses webhooks, where Anthropic POSTs session state transitions to an HTTPS endpoint that the shop runs.

With streaming and polling, the shop's code makes the request. With webhooks, Anthropic makes the request to the shop.